**Which flagged messages can I read on AWS or Google Cloud?**

*I'm new to this. We use Claude Platform on AWS, and a sister team uses Claude Models on Google Cloud (Anthropic managed). What can the Safety Cases API actually let us open?*

Both platforms follow the same rules in the beta Safety Cases API. A message is readable only when one of your Safety Cases lists it. A Safety Case is something Anthropic sends you to investigate, and its flagged messages appear in `transcripts`. Messages that you sent with a user profile are excluded, so a read won't get them on either platform. For one of those, use the message's Transcript file in the workspace's Case bucket, if the workspace has a Case bucket.